A podcast producer has transcripts of a long interview series and wants listeners to type questions and get answers drawn from what the guests actually said. A colleague in the same studio wants to analyze a lengthy annual report full of charts without making every answer slower.

Anthropic recommends prompt caching, its feature for caching frequently used context between API calls, for both jobs. For "talking to" books, papers, documentation, podcast transcripts and other long-form content, the approach is to embed the entire document or documents in the prompt and let users ask questions about them. For large document processing, Anthropic says complete long-form material, including images, can go in the prompt without increasing response latency. The producer would embed the full transcripts, and the colleague would include the whole report with its images.